Every request object has a base URL in the Claude API Java SDK release for API version `2026-10-21`, whether your code or the SDK created it. SDK-built requests had one in v2 as well. Hand-built ones could go without, and in v2 reading the URL from such a request gave `null`. The getter involved is `HttpRequest.baseUrl()`: its declared type stays `String`, but a `null` result can no longer occur.

```java
HttpRequest request = HttpRequest.builder()
    .method(HttpMethod.GET)
    .baseUrl("https://api.anthropic.com")
    .build();
String url = request.baseUrl(); // never null
```